**Q: I haven't run the valuation yet, but I'd love to see the layout. Can the initiating-coverage skill put the report together now with a placeholder where the valuation goes?**

It is written to refuse that. The initiating-coverage skill in Anthropic's anthropics/financial-services repository tells Claude not to start Task 5 (Report Assembly) unless Tasks 1-4 are all complete. Those tasks are company research, financial modeling, valuation analysis and chart generation. If any is missing, Claude is to stop immediately and tell you which tasks must be completed first, which in your case includes Task 3. The skill rules out creating placeholder content, substituting missing sections or assembling an incomplete report. Its stated reason is that "The report requires ALL inputs to be publication-ready."